**After I append a standing instruction as a system message, must my cache breakpoint stay in front of it for the rest of the session?**

No, it can advance. In the Claude Messages API, on supported models such as Claude Opus 5.6, a mid-conversation system message (a `role: "system"` entry in `messages`) becomes part of the stable history once it is in the conversation. On the next turn, move your `cache_control` breakpoint past it, or let top-level automatic caching do so, and the instruction is read from cache like any other turn.

The exception is a turn-scoped message (`clear_at: "next_user_message"`, in beta). Its blocks can't carry `cache_control`, and once cleared it is never part of a cache key.